The `cma-server` profile, which `cma-server-admin login` writes for the `ant` CLI, is no guarantee of where a request goes. Whether a developer passes the profile or activates it, `ant` can still send a request to `api.anthropic.com` instead of the self-hosted Claude Managed Agents server as long as `ANTHROPIC_BASE_URL` is not set. Any key, secret, or other data in that request travels to `api.anthropic.com` with it. Setting the variable to the server's URL is what points `ant` at the server.